A legal operations specialist maintains her firm's drafting add-on for Claude and has revised its files. She wants to ship the revision and to know whether colleagues will get it automatically.

Create Plugin Version in the Claude API adds a version to an organization-owned Plugin by uploading the new version's files:

```
POST /v1/organizations/plugins/{plugin_id}/versions
```

The uploaded version becomes the one served to members, with one exception: it does not if the Plugin's served version has been pinned. Pinning happens when someone uses Update Plugin (`POST /v1/organizations/plugins/{plugin_id}`) to choose which stored version is served. If nobody has pinned her Plugin, her colleagues move to the revision. If it has been pinned, the revision is stored and they keep receiving the pinned version.